Priya analyzes sales data on a MacBook at work and on a Linux desktop at home. She installed the Claude Code extension for VS Code on both machines last week, and she has been clicking around the chat panel looking for a place to adjust how the extension behaves.

The extension's options live in VS Code's own settings editor. On the Mac, she presses `Cmd+,`. On Linux the shortcut is `Ctrl+,`, and Windows uses `Ctrl+,` too. Once the settings editor is open, she types "Claude Code" into the search box to bring up the extension's settings.

If Priya already knows which option she wants, she can search for its full name instead. Every Claude Code extension setting has a full name that starts with `claudeCode.`, for example `claudeCode.useTerminal`.